A hotel group's platform team is automating Claude's rollout across its properties. One property's Slack workspace belongs to the organization but has no Claude record, and the developer is hunting for a call that registers it, plus a matching call to delete it after testing.

The Claude Tag API, in beta for Claude Enterprise organizations only, has no dedicated call for either. A workspace is "set up" once Claude Tag holds a settings record for it. For a workspace that you own and that lacks this record, two events create it: Claude's first use in the workspace, or your first Set Up Slack Channel request for a channel inside it. Other endpoints don't set up workspaces.

The developer can pick a channel at the property and call Set Up Slack Channel for it. He should drop the cleanup step, because no endpoint removes a workspace.